When champions in the departments are adding skills to an organization's Claude skill library faster than the central program team does, one of three markers of a mature rollout has been met. A second is that no major department lacks either an active champion or a plugin that someone owns. The third concerns reporting: ROI is reported each quarter in terms of business value, going beyond time savings alone. With all three present, Claude Academy's playbook considers the rollout to be in steady state.